Counting rows is how a script at a hospital-linen supplier decides that it has finished reading staff Claude budgets. It also tries sending `page=2`, guessing that pages are numbered.

Both habits are wrong for the Spend Limits API, available to Claude Enterprise organizations. Two endpoints are paginated: `GET /v1/organizations/spend_limits/effective` and `GET /v1/organizations/spend_limit_increase_requests`. Each request returns up to `limit` rows plus `next_page`, an opaque cursor, meaning a value to hand back without interpreting or editing it. The script passes that cursor unchanged as the `page` parameter on the next request and repeats until `next_page` is `null`, which marks the end. The filters must stay the same throughout, or the request fails with a 400. Anthropic's SDKs and the `ant` CLI fetch further pages automatically, with `limit` setting the page size rather than the total.